**Q: How do I tell from the Compliance API when our Inference hooks setup was created, edited or removed? I can't find a "created" event.**

Creation and editing share one type. Inference hooks sends prompts, responses and files or their details to an endpoint and waits for a verdict. In the Compliance API activity feed (`GET /v1/compliance/activities`), `inference_hooks_config_updated` records that an organization's Inference hooks configuration was created or updated. Removal of the configuration is recorded as `inference_hooks_config_deleted`.

The updated activity also reports settings such as `enabled`, `enforcement_mode` and `fail_mode`. Both activities include an `actor`. To list them together:

```
GET /v1/compliance/activities?activity_types[]=inference_hooks_config_updated&activity_types[]=inference_hooks_config_deleted
```